Kofi develops translation-management software. When Claude works through a large localization job, he wants it to hand the terminology check to a dedicated helper and carry on with the rest. His customers use Claude in several places, so he needs to know where that handoff will happen.

Agents are the piece of a Claude plugin built for this. They are optional specialists that Claude can delegate part of a task to, so Kofi can package a terminology specialist as an agent in his plugin.

Support differs by surface:

- Cowork and Claude Code run plugin agents.
- Chat skips them, except in a conversation with the unified Claude experience.

A translator using the plugin in Cowork gets the delegation. One using chat outside the unified Claude experience does not, because the agent is skipped there.